**Changing the page size when listing skill versions**

Twenty results per page is the default when a client lists a skill's versions through the Claude API's beta endpoint `GET /v1/skills/{skill_id}/versions` (List Skill Versions). A client that wants smaller or larger pages can pick any size from 1 up to 1000. That size is passed in the query string as the optional `limit` parameter, for example `?limit=1000` for the largest allowed page.